The `monthly` period governs every Claude Enterprise spend limit, since the Spend Limits API supports no other. Spend returns to zero at 00:00 UTC on the first day of each calendar month, and `period_to_date_spend` accumulates from that starting point. Two cautions apply. Client code should regard `period` as an open set of values rather than assuming `monthly` forever. The spend figure is informational rather than transactional, because it might come back as `"0"` while the spend reading is temporarily unavailable.